**Q: I imported `VaultCreateParams` from `com.anthropic.models.beta.vaults`, but my IDE can't find `CredentialCreateParams` in the same place. Where is it?**

Look one package deeper. In the Anthropic Java SDK, the classes for credentials inside a Claude Managed Agents vault (the beta store for MCP server credentials) are in `com.anthropic.models.beta.vaults.credentials`. That package covers the create and update request params, along with the MCP OAuth types for creating a credential, updating it, and setting or changing its refresh details.

```java
import com.anthropic.models.beta.vaults.credentials.BetaManagedAgentsMcpOAuthCreateParams;
import com.anthropic.models.beta.vaults.credentials.BetaManagedAgentsMcpOAuthRefreshParams;
import com.anthropic.models.beta.vaults.credentials.BetaManagedAgentsMcpOAuthRefreshUpdateParams;
import com.anthropic.models.beta.vaults.credentials.BetaManagedAgentsMcpOAuthUpdateParams;
import com.anthropic.models.beta.vaults.credentials.CredentialCreateParams;
import com.anthropic.models.beta.vaults.credentials.CredentialUpdateParams;
```

Your existing import is correct: `VaultCreateParams` stays in the parent `vaults` package.